**Q: Am I right that MCP Inspector is still the testing tool in mcp-builder if my server is in Python instead of TypeScript?**

Yes. Anthropic's mcp-builder skill, a guide for building MCP (Model Context Protocol) servers, names MCP Inspector as a testing tool for both languages. What differs is the check listed before it. For a Python server, Phase 3 (Review and Test) says to verify syntax with this command, where `your_server.py` stands for the server file:

```
python -m py_compile your_server.py
```

The Python list therefore has two items: the syntax check and the MCP Inspector test. TypeScript servers verify compilation with `npm run build` instead.